**Q: We turned on Chat and Cowork unified, and since then the anthropic-skills number in our plugin analytics has been sliding. Did people stop using skills?**

Not necessarily. The `anthropic-skills` row in the Claude API's beta `GET /v1/organizations/analytics/plugins` endpoint collects skills that the Claude desktop app adds to some of the Cowork and Claude Code sessions it runs. Skills used in chat or in cloud sessions almost never add to it.

Chat and Cowork unified brings Cowork's features into claude.ai chat. If your members' work moved into chat or into cloud sessions after you turned it on, the row can drop while skill use has not fallen at all. To see whether skill use really changed, check the analytics `/skills` endpoint.